**Finding and adding a remote connector**

To see which web-based connections Claude offers and to add one, for instance when hooking up a cloud service that should be usable on every Claude surface, a user can go to either of two locations. One is the connectors page, and the other is the Connectors Directory. Both are starting points for remote connectors, which need no extra setup on other surfaces once connected.